A startup generates grant-proposal drafts for small nonprofits. Its pipeline asks an agent for a draft, sends that draft to a second prompt with a checklist, pastes the criticism back, and repeats. The glue code has become the most fragile part of the product.

Claude Managed Agents (beta) has this pattern built in under the name outcomes. An outcome is a rubric-graded iterate loop, and a rubric is the set of criteria that the work is judged against, much like the startup's checklist.

The client starts by sending a `user.define_outcome` event to the session. A grader then evaluates the agent's work. Evaluation is reported through `span.outcome_evaluation_*` events, so the startup's backend can watch for those events to follow the grading of a draft and can retire its own draft-and-critique loop.